**Managed policy settings and programmatic options (TypeScript Agent SDK)**

A managed policy setting takes priority over a programmatic option, meaning one that the application sets in code, when both set the same key in the TypeScript Agent SDK. The managed value is the one that applies. The rule has exceptions, and one of them is an `effortLevel` passed to `applyFlagSettings()`.